**Decision guide: which Redocly plugin skill fits an API description task**

The Redocly plugin for Claude bundles a Redocly connector, which connects to redocly.com, with seven skills: `recheck-config`, `recheck-lint`, `redocly`, `redocly-api-docs`, `redocly-authoring`, `redocly-cli` and `redocly-lint-rules`. Three of these name the API description formats that they work with, and the choice among them turns on the goal.

**If the goal is to check or transform a description,** the match is `redocly-cli`, the skill for the Redocly CLI command-line tool. It is used to lint, bundle, split or join an API description and to apply decorators or overlays.

**If the goal is to enforce a convention,** the match is `redocly-lint-rules`. It implements a Redocly CLI lint rule, placed in the user's `redocly.yaml` or in a custom plugin.

**If the goal is to add or change API reference docs in a Redocly project,** the match is `redocly-api-docs`. Its topics include rendering the description, the URL of the reference, where it sits in the sidebar or navbar, and code samples.

The formats named for each skill are not identical:

| Skill | Formats named |
|---|---|
| `redocly-cli` | OpenAPI, AsyncAPI, Arazzo, Overlay, and Markdown docs |
| `redocly-lint-rules` | OpenAPI, AsyncAPI, Arazzo, Overlay, OpenRPC, GraphQL |
| `redocly-api-docs` | OpenAPI, AsyncAPI, GraphQL, SOAP (WSDL) |

OpenAPI and AsyncAPI appear in all three rows. OpenRPC is named only for `redocly-lint-rules`, and SOAP (WSDL) is named only for `redocly-api-docs`. For a GraphQL description, a new lint rule goes to `redocly-lint-rules` and a rendered reference goes to `redocly-api-docs`.